Anthropic's case study on Bito reports two gains for teams that used Bito's Claude-powered tools. They reported a "$14 return per $1 spent on AI developer tooling," and they recovered "1 full work day per sprint" that had previously gone to tedious review processes.